# The four streams in the Claude Desktop on 3P telemetry export

Claude Desktop on third-party (3P) can send session activity to an OpenTelemetry collector that you run. The export holds logs and metrics, and the `service.name` value tells you where each record came from.

| `service.name` | Source |
| - | - |
| `cowork` | Chats and tasks |
| `claude-code-desktop` | Code sessions, unless `otlpResourceAttributes` sets a different `service.name` |
| `claude-desktop` | The desktop application's own events |
| `claude-code`, or the `service.name` that you set | Signed-in terminals, if you manage Claude Code in the terminal from the Enterprise Admin Console |

The `claude-desktop` stream reports on the application itself, and the `otlpDesktopLogLevel` key sets its log level. Its events include `desktop_ssh_sandbox_check_failed`, `desktop_ssh_policy_check_failed`, `desktop_local_policy_check_failed`, `builtin_m365_call`, `lam_vm_edr_extension_install_completed`, `lam_vm_edr_extension_install_failed`, and `custom3p_token_limit_reached`.

The last of these, sent by Claude Desktop 20.12914.0 or later, means that a user reached the token limit that you set. It reports the tokens counted, the limit, and the minutes left until the limit resets. One device can repeat the event in a single window, for example after an app restart, so an alert should count each user once.

Conversation titles travel on this stream too. A `desktop_session_title_set` event carries the title of each task and Code session, together with the Claude Code `session.id` to join on. Two settings govern it separately. The event is exported only when `otlpDesktopLogLevel` is `info` or `debug`, and the title text appears in it only when `otlpContentCapture`, the key that adds content to the export, includes `userPrompts`.